General availability for Anthropic's computer use tool arrived together with a new toolset version. According to the company's claude.com changelog, the tool moved out of beta, and the announcement was filed under the API account type. A developer looking for the identifier of the release that ended the beta period will find it under the name `computer_toolset_20260801`.